**Q: A colleague and I both updated the same Claude Tag Bundle's GitHub repositories this morning. Whose change counts?**

The later of the two updates wins. Update Bundle Repositories, a beta organization endpoint in the Claude API, replaces the lists of GitHub repositories that a Bundle grants Claude write access or read-only access to:

```
POST /v1/organizations/claude_tag/bundles/{bundle_id}/repositories
```

Suppose you both sent the write-access list and your colleague's update came second. Your colleague's list is the one that stands. To check the result, send a `GET` to the same path. It returns the repositories by their current names, though it omits access to a personal account's repositories and access that Claude's GitHub App cannot use now.